The `iss` claim in a JWT submitted to Workload Identity Federation on Claude Platform must equal the registered `issuer_url` exactly. Any difference, including the scheme or a trailing slash, produces `401 authentication_error`. This command prints the claim from a token held in the `JWT` shell variable, ready for a byte-for-byte comparison with the registered value:

```bash
jq -rR 'split(".")[1] | gsub("-";"+") | gsub("_";"/") | @base64d | fromjson | .iss' <<< "$JWT"
```